**Q: My plugin is still recorded as installed, but its files seem gone and Claude Code reports it as "not cached". Surely I have to uninstall it first and start over?**

No uninstall is needed. When the error `Plugin "<name>" not cached at <path>` concerns a plugin that isn't enabled by a repository's `.claude/settings.json`, a plain install from your shell repairs it:

```shell
claude plugin install <name>@<marketplace>
```

That command re-downloads a plugin whose install directory is missing even though Claude Code still holds its install record. Next, type `/reload-plugins` in your running Claude Code session. The entry disappears from the **Errors** tab of the `/plugin` panel, and the plugin is listed under **Installed**. If a repository's `.claude/settings.json` does enable the plugin, run the command from that project with `--scope project` added instead.